The 5-minute prompt cache on the Claude API may not last through a task in which Claude thinks for a long time. If the task outlasts those five minutes, the hits that a developer expected on the following request can be lost. The alternative for such workloads is the 1-hour cache duration, which keeps cache hits across tasks with long thinking.